`~/.claude/skills/` and `.claude/skills/` are the two locations for custom Agent Skills in Claude Code. The first holds personal Skills and the second holds project Skills. Each Skill is a directory containing a `SKILL.md` file of instructions. Because custom Skills in Claude Code are filesystem-based, no API upload is needed, and Claude discovers and uses them automatically.